Voice AIs embedded in almost every software product, smartphone, and wearable, speaking all languages, with indistinguishable voices and human-level emotional intelligence: this is a prediction of what voice AI will be "in a few years," when it becomes omnipresent and the primary interface between people and AI. The forecast belongs to Hume AI founder Alan Cowen, quoted in Anthropic's case study of his company.